Only two rule scopes leave a Workload Identity Federation issuer open to updates by an OAuth caller on Claude Platform: `workspace:developer` and `workspace:inference`. As soon as the issuer backs a federation rule with any other `oauth_scope`, such as the `org:admin` rule that lets a CI workload manage federation, an OAuth caller cannot change that issuer. Where the update is allowed, it is a `POST`, and reading the issuer is a `GET`, both on the Admin API path `/v1/organizations/federation_issuers/{issuer_id}`.